Priya maintains software for a telehealth startup. Her Linux service has a worker thread that finishes a job and then calls the Zoom Video SDK directly. Every such call comes back with error 2, and she wants to know what she did wrong.

The thread is the cause. According to the video-sdk/linux skill in the partner-built Zoom plugin (anthropics/knowledge-work-plugins), all calls to the Zoom Video SDK for Linux must be made on the main thread. SDK calls from a background thread return error 2, named Internal_Error. The fix that the skill gives is `g_idle_add()`, which schedules the call on the GLib main thread. Priya's worker should hand the SDK call to `g_idle_add()` rather than make it itself. The skill covers this in `examples/command-channel.md`, its example of the command channel with threading.